**From route name to server: three lists in a Claude Enterprise MCP tunnel**

An internal MCP server can appear in up to three places in the tunnel stack's Helm values, and each place answers a separate question.

The first is `gateway.config.routes`, which says where requests go. A stack must have one route or more. Names are limited to lowercase letters, digits, and hyphens, and the internal URL is written `scheme://host:port` with no path after the port. A URL that begins with `https://` additionally needs one of two proxy settings: `include_system_cas`, or a mounted `ca_file`. Only MCP servers that require OAuth are valid targets, along with their authorization server when sign-in calls for it. It does so in two cases: the authorization server sits inside your network, or its source-IP allowlist blocks Anthropic.

The second is `allowed_ips`, under an `upstream` key placed beside `routes`. It bounds the addresses that the stack's proxy can contact. Supplying the list replaces the default private ranges, so it has to cover every routed server, and keeping its IPv4 ranges as tight as possible guards against server-side request forgery.

The third exists only if you use the chart's egress policy. `networkPolicy.egress.mcpServers` identifies servers either by labels and namespace or by CIDR:

```yaml
networkPolicy:
  egress:
    enabled: true
    mcpServers:
      - {labels: {app: docs-mcp}, namespace: docs, port: 8080}
      - {cidr: 10.0.12.7/32, port: 9000}
```

A default rule allows pods in the release's own namespace, and that rule ends as soon as `mcpServers` has its first entry. Servers that share the namespace with the release therefore need entries like any others.